**Onboarding memo: you have inherited the slow ticket router**

Welcome to the team. Your first assignment is the ticket router, which calls the Claude API and which support staff describe as sluggish. Two resources will help, and they serve different purposes.

*For our own code.* Open Claude Code and run this command:

```
/claude-api latency-optimize
```

It is part of the Claude API skill, and Claude Code is the place where you run it. The command does two things for us. First, it measures where the router spends time waiting for the Claude API, so you are working from measurements and not from hunches. Second, it tests changes intended to shorten that wait without lowering the quality of the output. The second job matters because a router that answers sooner but files tickets in the wrong queue is no improvement.

*For learning the method.* If you have never run a latency project, study a worked example beforehand. The Claude Cookbook has a notebook on latency optimization for the Claude API at https://platform.claude.com/cookbook/latency-optimization-latency-optimization. You can run it yourself. It builds a latency eval, meaning a test that measures response time, for a sample agent. Keep in mind that its subject is that sample agent and not our router, so treat it as study material.

*One caution about order.* It is better to engineer a prompt that works well without model or prompt constraints first and to try latency reduction afterward. Cutting latency too early can keep you from seeing what top performance looks like. Confirm that the router's prompt classifies tickets well before you start shaving time.

In short, read and run the Cookbook notebook to see the process on a sample agent, and use `/claude-api latency-optimize` in Claude Code when you turn to our application.